"How do I test the key before using it?" asks an engineer at a podcast-ad marketplace. She has registered the company's own encryption key for Claude Platform on AWS and has been searching for a call that checks it.

That platform has no external-key validate endpoint. A customer-managed encryption key (CMEK) is validated when it is attached to a workspace, so her procedure has two steps: register the external key, then attach it. The attach step is where validation happens.

She can do this by API, since the CMEK external-key and workspace endpoints are among the Admin API endpoints that work on Claude Platform on AWS. Those requests go through Amazon's gateway, signed with her AWS credentials; Admin API keys and OAuth tokens don't work there. Keys can also be registered and attached in the Claude Console, with no script at all.